Identical code, two results: a loop that prints Claude's reply compiles in a developer's scratch console app, yet the compiler rejects `.Select` once he pastes it into a freight company's long-lived invoicing project.

```csharp
foreach (var text in response.Content.Select(b => b.Value).OfType<TextBlock>())
{
    Console.WriteLine(text.Text);
}
```

The difference is `ImplicitUsings`, a project setting that imports common `System` namespaces automatically. Examples for Anthropic's C# SDK assume it is on, and `dotnet new console` turns it on, which explains why the scratch app worked. He should check the invoicing project's `.csproj` for the line `<ImplicitUsings>enable</ImplicitUsings>`. When that line is absent, the file has to state whichever `using System...;` lines its code needs:

```csharp
using System;
using System.Linq;
using System.Collections.Generic;
using System.Threading.Tasks;
using System.IO;
```

For this loop, `System.Linq` is the one that supplies `Select` and `OfType`.